**Q: Our product is a command-line tool with no web interface. I gather Video Creation Skills can record a demo from a terminal as well as from an app. Is that right?**

That's right. The Video Creation Skills plugin for Claude names three places it records product demos from: your web app, your macOS app or your terminal. A command-line tool fits the third case, since the demo is recorded from the terminal. For desktop applications, macOS is the platform that the plugin's listing on the Claude marketplace names. Product demos are one of several video types the plugin has Claude make, alongside concept explainers, tutorials, launch clips and 9:16 reels.